**SDK: streaming partial messages and echoing user input**

*I drive Claude Code programmatically. Can I get partial messages as they stream? I'd also like user messages echoed on stdout and an ID on each message.*

The Claude Code SDK added all of that across two releases. Partial message streaming came in 1.0.109 (September 9, 2025) through this CLI flag:

```
--include-partial-messages
```

The other two came earlier, in 1.0.86 (August 22, 2025). That version added UUID support for all SDK messages, along with a flag that replayed user messages back to stdout:

```
--replay-user-messages
```

The product name has since changed: with 2.0.0 (September 29, 2025), the Claude Code SDK became the Claude Agent SDK.